**We have a routine task that comes around again and again. Do I need a step of my own inside the workflow every time it runs?**

Not necessarily. AI Fluency for Scientists, the beta course on Claude Academy, describes a role for this case called "You running the system," meant for routine work that repeats. The AI does the whole workflow, and you aren't in it. Your job is to watch the results, see how well the workflow performs and fix the weakest step, which improves the workflow itself. Standing outside the workflow does not remove your responsibility: in this role, as in the other four that the course describes, you are still accountable for the work.